Smart reports for Claude Enterprise have a stated purpose and a stated limit. According to Anthropic, they help an organization understand adoption and plan investment. Anthropic also says they "aren't for evaluating individual performance or making employment decisions." A smart report covers a chosen team, grouping its work with Claude into workstreams and showing spend, deliverables and common points of friction.